**Number keys and `Tab` for a waiting session**

When a Claude Code background session asks you to pick among set options, one keystroke selects an option: its number, pressed while the reply input is empty, puts the choice in the input, and `Enter` submits it. A free-form answer is still allowed. An open-ended question takes a typed response, and any suggested reply displayed in the empty input can be pulled in with `Tab` and revised first. Both shortcuts belong to the peek panel in agent view (`claude agents`, research preview).